**I've just found the Framer plugin in the Claude marketplace and I'm new to this kind of thing. What do I actually have to do to get going?**

The Framer plugin's listing on claude.com describes three steps. First, you connect your Framer account. Second, you share a link to the Framer project you want to work on. Third, you describe what you want to build or change on that site. For example, once the account is connected and the project link is shared, you might write that you want a new page added or the wording on an existing page updated. Creating pages and updating copy are both among the tasks the listing says the plugin handles.